A team may want Claude Code to stop sending operational telemetry once its traffic runs through a proxy or LLM gateway. With a custom `ANTHROPIC_BASE_URL` in place, that telemetry isn't covered by the team's customer-managed encryption key (CMEK) on Claude Platform. One environment variable with the value `1` switches it off, and its name is `DISABLE_TELEMETRY`:

```bash
export DISABLE_TELEMETRY=1
```